**Q: Which outside tools can Anthropic's knowledge-work engineering plugin connect to? Is it limited to GitHub, Jira and Slack?**

It isn't limited to those three. The engineering plugin in anthropics/knowledge-work-plugins groups its MCP integrations, the connections to external tools, into six categories. Source control has GitHub and GitLab as examples, and project tracker has Linear, Jira and Asana. Monitoring lists Datadog and New Relic, while incident management lists PagerDuty and Opsgenie. Chat has Slack and Teams, and knowledge base has Notion and Confluence. These product names are examples of each category. The full list of supported integrations is kept in the plugin's CONNECTORS.md file.